A biologist whose day involves database lookups, handling DNA and protein sequences, and reading papers and their figures may want to know which standard AI test covers that routine work. More than 2,400 multiple-choice questions built on those activities make up one such benchmark. Its name, as given in Claude Academy's AI Fluency for Scientists (beta), is LAB-Bench.